**Code review: parsing the output of the test data generator**

This cell comes from the Claude Cookbook's Python notebook on generating synthetic test data for prompt templates, which uses the Anthropic Python SDK and `claude-sonnet-5-5`. Here `result` is Claude's response text, `variables` is the set of placeholder names in the template, and `USER_EXAMPLES` is the list of example cases.

```python
planning_match = re.search(r"<planning>(.*?)</planning>", result, re.DOTALL)
if planning_match and not planning_text:
    planning_text = "<planning>\n" + planning_match.group(1).strip() + "\n</planning>"

extracted_variables = {}
for var in variables:
    var_match = re.search(f"<{var}>(.*?)</{var}>", result[result.index("<variables>") :], re.DOTALL)
    if var_match:
        extracted_variables[var] = var_match.group(1).strip()

USER_EXAMPLES.append(extracted_variables)
```

**The guard on the plan.** The first search captures whatever Claude wrote between the planning tags, across multiple lines because of `re.DOTALL`. The assignment needs two conditions: a match exists, and `planning_text` is still empty. Removing `not planning_text` would let a later response overwrite a plan that was already stored or edited by hand, so the condition should stay.

**The re-wrapping.** The capture group excludes the tags. The code strips surrounding whitespace and puts `<planning>` and `</planning>` back, each on its own line, so the stored plan is a complete tagged block.

**The slice.** Each variable is searched for only in the part of `result` that starts at `<variables>`, so text ahead of that tag is ignored. A value that is found gets stripped and saved in the dictionary under its variable name, and a variable with no match is skipped.

**The last line.** Appending the dictionary turns the new case into an example. Passing the list to `get_test_data(prompt_template, USER_EXAMPLES, planning_text)`, the notebook's generation helper, has Claude work with that example, in the hope of a noticeably different next case. Variety is not assured.